**Closing open sessions before locking someone out of Claude Enterprise**

Sessions that a member already has open might survive when the only action taken is switching off their identity provider account. An administrator of a Claude Enterprise (claude.ai) organization therefore handles the sign-outs first. The identity provider sign-out leads, and the Claude sign-out comes second, available through the Admin API's beta `POST /v1/organizations/users/{user_id}/sign_out` endpoint. Only after both does the last step arrive, which is removing the member or, in organizations that require single sign-on, disabling the account in the identity provider.